Judges at a dog-agility club rely on an agent that scores runs against a fixed penalty table, and the table must not change even inside the sandbox. The developer's plan is to lock the folder at the container level.

That plan breaks the run. The table is a memory store attached with `access: "read_only"` in a Claude Managed Agents self-hosted sandbox (beta). A read-only volume mounted at the store's path places a directory there, and the worker fails the work item if anything already exists at that path.

Restrict the tools instead. `write` and `edit` already refuse to change files in a read-only store's directory. The remaining routes are `bash`, custom tools and MCP servers served from the sandbox. Disable `bash` for the scoring agent, and give it no custom tools or MCP servers that write to the sandbox's filesystem.